Find Your Great's connector listing on the Claude marketplace suggests five prompts for asking Claude about one's own work record. They are "What did I work on this week?", "How are my evaluation scores trending?", "Draft an impact update for my manager covering the last two weeks.", "What decisions did I make on the authentication project, and why?" and "Where did my time actually go last quarter?"